Arnab Bose, Asana's Chief Product Officer, said the split between working with an AI teammate (Asana's term for its AI agents) and training it is intentional. Asana's communications team owns the company's voice and tone, so it would supply the editors and admins of an agent that writes. Bose can draft with such an agent but cannot modify its behavior. He added that one or two people on a team become experts and set things up correctly, and everyone else gets the same benefits without needing to understand skills, behavior, and memory.